**Q: Claude Code refuses our internal plugin marketplace even though it's under `extraKnownMarketplaces` in managed settings. We run Claude Desktop on 3P with user marketplaces switched off. Related?**

Yes. When Claude Desktop's `userPluginMarketplacesEnabled` is `false`, the marketplace must also appear in `strictKnownMarketplaces` in the Claude Code managed settings file, or Claude Code refuses it. The same requirement applies when the managed settings already have a `strictKnownMarketplaces` list.

Copy the `source` object that you used in `extraKnownMarketplaces` and add it to `strictKnownMarketplaces` in the same file. For a git marketplace, the object looks like this:

```json
{ "source": "git", "url": "https://git.acme.example.com/claude-plugins.git" }
```

Be aware that the list in your managed settings replaces the one that Claude Desktop supplies.